**The `user_profile_id` path parameter**

`user_profile_id` is the path parameter of the Claude API's Update User Profile endpoint, `POST /v1/user_profiles/{user_profile_id}`. It is a string that identifies which user profile the request will change. User profile IDs take the form `uprof_...`, and `uprof_011CZkZCu8hGbp5mYRQgUmz9` is an example. A user profile is the record of an entity that a platform serves through the API, such as an end-user of its product. With the example ID filled in, the request line reads:

```
POST /v1/user_profiles/uprof_011CZkZCu8hGbp5mYRQgUmz9
```